Claude's built-in browser in Claude Desktop is designed so that Claude doesn't see certain things a user types into a page: passwords in password fields, credit card information, one-time codes, and other information detected as sensitive, such as Social Security numbers. Detection won't catch everything, so other sensitive information might enter Claude's context. Claude does see a sign-in code that it finds in connected apps. Users should not enter information in the browser that they don't want Claude to see.